**Keeping an existing computer use tool definition through InvokeModel**

Developers who call Claude Fable 5.2 or Claude Mythos 5.2 on Amazon Bedrock can go on using the older computer use tool. No other platform allows this for Claude Fable 5.2: the same `tools` entry gets a 400 error there. An InvokeModel request enables the tool by listing `computer-use-2025-11-24` in the `anthropic_beta` array of its body. The tool type that this applies to is `computer_20251124`.